**Visual tokens in the Claude API**

Visual tokens measure what an image costs when it is sent to Claude. The count comes from the pixel dimensions: divide width and height by 28, round each result up, and multiply them.

```python
import math

def visual_tokens(width, height):
    return math.ceil(width / 28) * math.ceil(height / 28)
```

With this Python function, a 1456x819 image costs 52 * 30 = 1560 visual tokens. The maximum is 4784 for Claude 4.7 and later models and 1568 for all other Claude models.